**Member details in Connectors API responses**

Connectors API responses identify people by three values. Wherever an entry names a member of the Claude Enterprise organization, it includes that member's user ID, name and email address, so the output contains personal data. The rule covers all of the API's read endpoints, for connectors, connector requests and request blocks alike. This Admin API feature is in beta, requires `anthropic-beta: ce-connectors-2026-09-16` on every request, and isn't available to organizations with HIPAA readiness enabled.